**Which param and message types go with `client.Beta.Messages.New` when a Go struct is my schema for Claude? And how do field names map?**

Use the `Beta`-named types throughout: `anthropic.BetaMessageNewParams` for the request, `[]anthropic.BetaMessageParam` for the conversation, and `anthropic.NewBetaUserMessage(anthropic.NewBetaTextBlock("..."))` for a user turn. Struct schemas for structured outputs (Claude's schema-following JSON) are in beta in the Claude Go SDK. Put `json` tags on the fields, and the SDK generates and transforms the JSON schema from the struct:

```go
type Lead struct {
	Name         string `json:"name"`
	PlanInterest string `json:"plan_interest"`
}

var lead Lead
params := anthropic.BetaMessageNewParams{
	Model:     anthropic.ModelClaudeOpus5_6,
	MaxTokens: 1024,
	Messages: []anthropic.BetaMessageParam{
		anthropic.NewBetaUserMessage(anthropic.NewBetaTextBlock("Extract the lead: ...")),
	},
	OutputConfig: anthropic.BetaOutputConfigParam{
		Format: anthropic.BetaJSONOutputFormatParam{Schema: &lead},
	},
}
```

Pass `params` to `client.Beta.Messages.New` along with a context.